**`updateUserContext()` and `waitForReady()` in the Zoom plugin**

`window.zoomCampaignSdk.updateUserContext()` is the call that the Zoom plugin's Virtual Agent web example uses to refresh user context at runtime. It runs in an async handler for the `zoomCampaignSdk:ready` event. Before it, the handler awaits `window.zoomCampaignSdk.waitForReady()`, but only when that method exists on the SDK object.

```javascript
window.addEventListener('zoomCampaignSdk:ready', async () => {
  if (window.zoomCampaignSdk.waitForReady) {
    await window.zoomCampaignSdk.waitForReady();
  }
  window.zoomCampaignSdk.updateUserContext();
});
```

The plugin is partner-built and kept in anthropics/knowledge-work-plugins.